**Q: The ActiveCampaign plugin for Claude is just the email marketing side, correct? Nothing for sales pipelines?**

That is mistaken, because the plugin includes a component named deals-crm that manages the sales CRM (customer relationship management system) in ActiveCampaign. Its scope covers deals, pipelines, stages, deal notes, owner assignment and custom objects. The uses given for deals-crm include creating or updating deals and building or reorganizing a pipeline. A sales team that keeps its deals in ActiveCampaign can therefore work on individual deals and on the structure of the pipeline itself through Claude.